**Questions and Answers: Language Supports in `k12-lesson-differentiation` Science Materials**

*What happens when a teacher names no learner needs?*
Anthropic's `k12-lesson-differentiation` skill records a default in the teacher plan's header. Alongside the verbatim Performance Expectation (the standard), the grade, the duration and a one-sentence anchoring phenomenon, the learner-needs line reads "UDL defaults applied — CER sentence supports and vocabulary support across all tiers." UDL is Universal Design for Learning; CER is claim, evidence, reasoning.

*Which sentence supports do students see?*
All three worksheets print two. One frames an argument: "I claim ____. My evidence is ____. This supports my claim because ____." The other frames a change of mind: "I thought ____ but I observed ____. Now I think ____."

*How do the supports stay the same on every tier?*
They are pulled from the `shared` data, as are the vocabulary, the "If you finish early" anchor task and the reflective prompt, "What are you still wondering about?" As a result, `worksheet_group_a`, `worksheet_group_b` and `worksheet_group_c` match on these elements by construction.

*Does the term "CER" appear as a label on student pages?*
No. The skill treats "CER" and "sensemaking" as teacher vocabulary and tells Claude never to label anything with them on a printed worksheet. Students see organizer labels reading "Claim / Evidence / Reasoning", and the sensemaking frame opens with "Check your thinking".

*Can a worksheet include guidance for the teacher?*
It cannot. Teacher notes, look-fors and rationale are excluded from all three worksheets.